To keep users from unknowingly clicking malicious links, the Model Context Protocol (MCP) 2026-07-28 specification limits clickable URLs in elicitation, its feature for requesting user input. Servers SHOULD NOT place links meant for clicking anywhere in a form mode request, which gathers structured data. Clients, for their part, SHOULD NOT display URLs as clickable in elicitation fields. A single exception exists, and the consent and safe-opening rules still govern it: the `url` field in a URL mode elicitation request, which directs the user to an external page.